`direct` is the `-claim-mode` value with which `cma-dispatcher`, the Kubernetes dispatcher for Claude Managed Agents sessions, creates each Sandbox itself with no SandboxClaim. It writes a fresh per-sandbox nonce into a Secret that only the fetch container reads, through an env valueFrom. The pod presents the nonce, and the dispatcher accepts it only from the address of that sandbox's own Running pod. The mode is for clusters that ban projected tokens in a sandbox. The GKE add-on is one: it serves SandboxClaims, but its admission policy bans every kubelet-issued credential in a sandbox pod.